**Q: My understanding is that Oak's library covers the whole national curriculum from Key Stage 1 up to Key Stage 4. Is that correct?**

Yes, by Oak's own description. Oak National Academy's Claude connector listing says its library of lessons and resources covers every national curriculum subject across Key Stages 1 to 4. The listing makes two further claims about how the library is built. It is all planned for progression across these phases, and it has cross-curricular links between subjects. One qualification applies when you reach the library through Claude: copyright and licensing restrictions keep a small amount of Oak's content out of the connector.